A bakery owner has a long list of website problems and one free afternoon. One item is that the site says she's open Mondays when she isn't. She can't tell which problems are serious.

The audit checklist in the seo-ai-visibility skill, from Anthropic's Small Business plugin, scores every finding on two axes, impact and effort, and ranks by impact first.

Impact has three levels. A high-impact finding blocks discovery entirely or states something false about the business. A medium-impact finding reduces how well a page performs or how accurately it is understood. A low-impact finding is a real improvement with no urgency.

The wrong Monday hours are a false statement about the bakery, so they score high. Since impact decides the ranking first, that finding sits above medium and low ones, even ones that would be quicker to fix.